A Console Admin API key can't add, change, or delete an OpenTelemetry destination in a Claude Console organization, and it can't change which workspaces a destination covers. These Admin API requests use paths under `/v1/organizations/telemetry_destinations`. Having **Allow API keys to perform sensitive actions** turned on doesn't lift the restriction, because the key isn't attached to a user or service account.